**Q: Once I've set up a few subagents in Claude Code, how does a task end up with one of them? Do I have to pick?**

There are two routes, per Anthropic's "Skills explained" guide (March 5, 2026). Claude automatically delegates tasks to appropriate subagents based on their descriptions, or the user can explicitly request a specific one. Subagents are specialized AI assistants with their own context windows, available in Claude Code and the Claude Agent SDK, and each operates with its own configuration. In that configuration the user defines three things: what the subagent does, how it approaches problems, and which tools it can access.